A PHP developer at a wine importer generates long tasting catalogs through Claude Models on Google Cloud (Google managed), with prompt caching on. To finish faster, his code raises the output limit when it continues a paused catalog, and it assembles the follow-up request in a different function from the first. Extra cache writes appear.

Both habits are suspects. With Resumable Messages, the beta feature for continuing a paused turn, two things can cause another cache write on this platform: the order of the JSON fields in a request, and a change to `max_tokens`. In PHP that parameter is `maxTokens`. Java spells it `.maxTokens()`, while C# and Go use `MaxTokens`.

He should compare the field order that the two functions produce and leave `maxTokens` unchanged when he resumes.